# Code Review: Imports in a Batch-and-Files Worker (Anthropic C# SDK)

The pull request adds a C# worker that uses two Claude API features, the Files API and the Batch API, and catches SDK errors. It arrived with these imports:

```csharp
using Anthropic;
using Anthropic.Models.Messages;
```

**Comment 1: batch types.** The worker refers to Batch API types, and those aren't in `Anthropic.Models.Messages` itself. They have a nested namespace, `Anthropic.Models.Messages.Batches`, which needs a `using` line of its own.

**Comment 2: file types.** Files API types come from `Anthropic.Models.Files`. The calls themselves go through `client.Files`, as in `client.Files.Download(fileId)`. Note the asymmetry with batches: the files namespace sits directly under `Anthropic.Models`, whereas the batch namespace sits under `Messages`.

**Comment 3: exceptions.** The catch blocks name `AnthropicRateLimitException`, `Anthropic5xxException` and `AnthropicApiException`. All three are declared in `Anthropic.Exceptions`, so please import it.

**Comment 4: the planned Vertex variant.** The description mentions trying `AnthropicVertexClient` later. That class is in `Anthropic.Vertex` and ships in a separate NuGet package. The other platform clients are packaged the same way: `AnthropicFoundryClient` in `Anthropic.Foundry`, `AnthropicAwsClient` in `Anthropic.Aws` and `AnthropicBedrockMantleClient` in `Anthropic.Bedrock`.

The corrected header for this change reads:

```csharp
using Anthropic;
using Anthropic.Exceptions;
using Anthropic.Models.Files;
using Anthropic.Models.Messages;
using Anthropic.Models.Messages.Batches;
```